**Optional fields of `$.ui.open` (Claude Code mods)**

`$.ui.open`, the JavaScript call that opens a pane from a Claude Code mod, takes an `id` plus seven optional fields:

- `title`: the pane's tab label when more than one pane is open
- `focus`: requests keyboard focus
- `closeOnEscape`: makes Esc close the pane
- `holdToasts`: in the terminal, holds toast notifications while this pane is the one showing
- `rows`: the height to ask for above the prompt
- `columns`: the width to ask for beside the transcript
- `placement`: `'full'` asks for the whole terminal in fullscreen rendering (v2.1.334 or later, in response to a user action)

```javascript
await $.ui.open({ id: 'hello-tabs', title: 'Hello tabs', closeOnEscape: true })
```